**`/clear` versus `/compact` in Claude Code**

`/clear` is for starting a new task in Claude Code, and `/compact` is for continuing a long one. The first removes the chat history and cannot be undone, while the second replaces the history with a short recap. A simple test picks between them: if your next prompt would make perfect sense in a brand-new session, run `/clear` before sending it. Every previous message is resent on every turn, so leftover history is paid for again with each new message.